### Are scripted tool calls a fixed batch decided up front?

*My impression is that Claude queues a list of calls and they all fire regardless of results. That seems wasteful.*

Results can steer the script as it runs. In programmatic tool calling on the Claude API (code execution tool `code_execution_20260120` or later, on supported models such as `claude-opus-5-6`), Claude writes ordinary Python control flow around your tools. A loop can quit at the first success and skip the remaining checks:

```python
for endpoint in ["us-east", "eu-west", "apac"]:
    status = await check_health({"endpoint": endpoint})
    if status == "healthy":
        break
```

A branch can pick the next tool from an earlier answer:

```python
file_info = json.loads(await get_file_info({"path": path}))
if file_info["size"] < 10000:
    content = await read_full_file({"path": path})
else:
    content = await read_file_summary({"path": path})
```